Over a weekend, a tabletop gamer writes a TypeScript page that invents tavern names. It has no server behind it, and the Claude API won't accept the calls that the page makes.

A request sent directly from a browser is a cross-origin (CORS) request. The Claude API accepts one only when it includes this header:

```
anthropic-dangerous-direct-browser-access: true
```

The TypeScript SDK sends the header when `dangerouslyAllowBrowser` is set to `true`.

Two warnings apply. Anyone who uses the page can read the key in its code, which is why web apps should call Claude from their own back end. Also, some organization and workspace settings, including legacy zero data retention (Legacy ZDR) and HIPAA readiness, block browser requests even with the header. If he shares the page with his gaming group, a back end that holds the credential is the fitting design.